# Walkthrough: One Cooking Session on the Gambit Robotics Device

This walkthrough follows a typical session as described in Anthropic's Gambit Robotics case study, which does not name the Claude model version. The device is a custom hardware platform with an RGB camera, a thermal camera, a microphone and a speaker, and Claude processes those inputs to guide the cook in real time through a recipe from any source.

1. **Intake.** The cook supplies a recipe as a photo, a URL or voice input. Claude extracts the ingredients, steps, times and temperatures.
2. **Structure.** The recipe is organized into prep steps, cooking steps and components such as protein, sauce and sides.
3. **Timeline.** Claude builds a live timeline of actions (add, stir, flip, reduce heat, remove), sequenced across burners.
4. **Prep check.** The cook can show prep work, such as chopped vegetables, to the device, and Claude evaluates whether they are ready for the next step.
5. **Monitoring.** Using vision and thermal data, Claude watches the stove and adjusts its guidance to what is actually happening. Throughout, it keeps the recipe, prior steps, elapsed time, user preferences and what just happened in context.
6. **Uncertainty.** If something is unclear, Claude pauses or asks rather than guessing.
7. **Changes.** A swapped ingredient, a new doneness preference or a step done out of order leads Claude to update the plan without restarting.

Beyond a single session, the system gradually personalizes recipes to the way that user actually cooks.